**Q: I upgraded the Python Claude Agent SDK and now get a `ValueError` on connect that seems tied to my skills list. One entry is `"/review"`. What changed?**

Version 0.2.129 of the Claude Agent SDK for Python introduced a breaking change: names passed in `ClaudeAgentOptions.skills` are validated at connect time. A name raises `ValueError` if it contains parentheses, commas, control characters, wildcards (`*` or `:*`), a leading `/`, surrounding whitespace or surrogate code points.

Your leading slash is the trigger. That entry was already broken before the upgrade: names with leading whitespace or a leading `/` built rules that could never match, so the skill was silently disabled. Drop the slash:

```python
from claude_agent_sdk import ClaudeAgentOptions

options = ClaudeAgentOptions(skills=["review"])
```